**Q: New to this. `pg_restore` is supposed to load my self-hosted Claude Managed Agents backup, but the file ends in `.age`. What do I do with it?**

The file is encrypted, and you decrypt it with the `age` encryption tool, version 1.4.0 or later. You need two things that were both created when the database was backed up: the backup itself (`cma_server-<old-version>.dump.age`) and its backup key (`cma-backup.agekey`).

The decryption part of the restore commands looks like this:

```bash
age -d -i cma-backup.agekey cma_server-<old-version>.dump.age
```

Replace both names with the paths to your own files. In the full restore commands, on Kubernetes and on Docker Compose, this output is piped into `pg_restore`, which loads it into a second database.